# Decision guide: Activity Feed or Safety Cases permissions on Claude Platform on AWS

Routes under `/v1/compliance` on Claude Platform on AWS serve two purposes, each with its own `aws-external-anthropic` IAM actions.

**To read the audit log,** grant `ListComplianceActivities`. It opens `GET /v1/compliance/activities`, the Activity Feed of the Compliance API. The feed spans the whole organization and contains access transparency events. Set up the Compliance API first, because the route errors until then. The grant needs `Resource: "*"`, since the action is account-scoped and a workspace ARN has no effect.

**To review messages flagged by automated safety monitoring,** choose among the Safety Cases API actions:

| Task | Action | Route |
| --- | --- | --- |
| List cases or open one | `RevealAccountComplianceReviewCases` | `GET /v1/compliance/review/cases`, `GET /v1/compliance/review/cases/{id}` |
| Read notices | `RevealAccountComplianceReviewNotices` | `GET /v1/compliance/review/notices` |
| Read flagged prompts and responses | `RevealAccountComplianceReviewItem` | `GET /v1/compliance/review/items/{id}` |
| Respond to a case | `RespondToAccountComplianceReviewCase` | `POST /v1/compliance/review/cases/{id}/respond` |

Message content is reachable through `RevealAccountComplianceReviewItem` alone. A response closes the Safety Case, so give the respond action to principals who should close cases.

**Is a managed policy enough?** For the Activity Feed, any managed policy with the `List*` wildcard already includes the action. For Safety Cases, only `AnthropicFullAccess` qualifies. `Get*` and `List*` match none of the four actions, whether the statement allows or denies, even though three of them authorize `GET` routes. A principal that should review cases without holding `AnthropicFullAccess` needs a custom policy that names them.